# Capacity planning memo: long documents on Opus models

**To:** the team that runs contract-length summarization on the Claude API
**Subject:** limits that change when traffic moves between Opus versions

**Context and output size.** Claude Opus 4.6, our oldest deployment, has a 1M context window and 128K max output tokens, and large outputs on it require streaming. It supports adaptive thinking, which is the recommended mode there. Claude Opus 4.8, the most capable model of the Opus 4 series, offers its 1M window at standard API pricing with no long-context premium. It is highly autonomous, strong on long-horizon agentic work, knowledge work and memory, and its writing is clearer and warmer. Any jobs on Claude Opus 4.7 can reach 4.8 with a model-ID swap and prompt re-tuning, because the two share one API surface and 4.8 adds no breaking changes.

**Rate limits.** The Opus 4.x models draw on a combined rate-limit pool. Claude Opus 5 has a separate bucket, so jobs moved to it stop consuming the 4.x pool. On Claude Opus 5, 1M is both the default and the maximum context, and max output is 128K.

**Prompt caching.** The minimum prompt length that can be cached is 1024 tokens on Claude Opus 4.8 and 512 tokens on Claude Opus 5. Our 700-token instruction prefix is below the first threshold and above the second.

**Features that must not be assumed.** Fast mode on Claude Opus 5 exists on the Claude API only. Claude Opus 5.6 and Claude Sonnet 5.6 have no fast mode unless their docs list it. Those two models also lack 300K batch output, so batch jobs planned around that output size need a new plan. They do not offer the `computer_20251124` computer use tool either, even on Amazon Bedrock.